**We want to log a dollar estimate before each `claude-opus-5-6` call. How do I get from a token count to a price in TypeScript?**

Multiply the counted input tokens by the price of one input token. For `claude-opus-5-6` on the Claude API, input costs $4 per 1M tokens, which works out to $0.000004 per token. The count comes from `client.messages.countTokens`, in the `input_tokens` field.

```typescript
const countResponse = await client.messages.countTokens({
  model: "claude-opus-5-6",
  messages: messages,
  system: system,
});

const estimatedInputCost = countResponse.input_tokens * 0.000004;
console.log(`Estimated input cost: $${estimatedInputCost.toFixed(4)}`);
```

`toFixed(4)` prints four decimal places, so a count of 10,000 tokens logs `$0.0400`. The result estimates input cost only. For a different model, use that model's per-token input price.